A developer who uses web search or web fetch on the Claude API can also have Claude run sandboxed code at no charge for the execution itself. This has been the case since February 17, 2026, and either of the two web tools qualifies. The feature that becomes free in this combination is code execution, which is priced separately when it is used standalone.